Anyone who wants to see `tool_parameters` in the OpenTelemetry tool_result events emitted by Claude Code, Anthropic's agentic coding tool, has to opt in. The gate was introduced in version 2.1.85, after which the parameters are left out of those events unless one setting is present. That setting is `OTEL_LOG_TOOL_DETAILS=1`.